Nothing changed in a logistics firm's shipment-status bot except a dependency update, yet all of its Claude API calls now end in 401 `authentication_error`. The calls pass through a company proxy that looks for the key only in the `X-Api-Key` header.

The upgrade moved the key. Anthropic SDK releases and releases of the `ant` command-line tool that send API version `2026-10-21` by default transmit the key like this:

```http
Authorization: Bearer <key>
```

A proxy or gateway that reads only `X-Api-Key` finds nothing there, and the result is a 401 even though the key itself is fine. Microsoft Foundry clients are the exception, because they do not send the key as `Authorization: Bearer`. The remedy is on the proxy side: change it to read the `Authorization` header. Retrying is no answer, as 401 is not retryable.